**Amazon Bedrock, Google-managed Google Cloud and Microsoft Foundry keep user profiles elsewhere**

Amazon Bedrock, Claude Models on Google Cloud (Google managed) and Microsoft Foundry have one setup rule in common: the user profiles that attribute requests to end customers are created in an Anthropic organization on a different platform. In most cases that platform is the Claude API. You use that organization's credentials solely to manage the profiles. Calls to Claude continue to authenticate with the credentials of the cloud platform you are on.